An organization that signs up for Claude Enterprise in mid-November 2026 gets less than two full months of promotional credits for vulnerability scanning, as does any organization joining after November 1, 2026. Its two months begin on the sign-up day, but a fixed end date cuts them short: the close of December 31, 2026, in UTC. That date ends the launch offer for Claude Security (beta) for everyone.